Which parts of the Zoom plugin for Claude should a developer read before writing an unattended service that manages a Zoom account? A contractor starting such a job for a client can take the answer from the plugin's guide "Backend Automation with Server-to-Server OAuth". Two skills are required. The first is `oauth`, marked as primary, which handles Server-to-Server (S2S) OAuth token management and token caching. The second is `zoom-rest-api`, which covers the account management and reporting endpoints that the service calls once it holds a token. The guide's list of skills used adds a third, `webhooks`, for real-time event notifications, though it is not one of the two required skills. The contractor would turn to `oauth` for authentication and to `zoom-rest-api` for endpoint details.